A district's professional development coordinator has one afternoon open on an in-service day. She wants AI training that fits in that slot and leaves each teacher with something to show for finishing.

The Claude Academy course "AI Fluency for pK–12 educators" fits that plan. It takes about 3 hours, includes 1 quiz, and ends with a completion badge. Teachers earn the badge in the final part, "Putting it all together," where they apply the 4D Framework (Delegation, Description, Discernment and Diligence) to a real task from their own work and plan their next steps. When she schedules the afternoon, the coordinator should block roughly three hours and ask teachers to have an AI tool available, since access to one is recommended for hands-on practice.